`http://localhost:3000`, or a similar address, is typically where the generated app can be reached; the precise URL should be checked in the agent's output or in `init.sh`. Starting the app means entering its folder, as in the README's `cd generations/my_project`, and then executing the agent-created setup script `./init.sh`. For Node.js apps, the typical manual alternative is `npm install` followed by `npm run dev`. These steps apply after the agent has finished or been paused in the Autonomous Coding Agent Demo, part of Anthropic's claude-quickstarts repository.